**Q: How do I launch the SRE agent in agent-sdk-workshop? Do I cd into its folder first?**

The breakout is started from the root of the `agent-sdk-workshop` repository, even though its files sit in `02-breakouts/sre-agent`. From the repository root, run:

```bash
./workshop breakout sre-agent
```

The command calls the `workshop` entry point with the `breakout` subcommand and the name `sre-agent`. That starts the SRE / Incident Response Agent exercise, an on-call assistant that investigates a mock alert on a checkout service. A good first message to send is the breakout's default test prompt, "checkout is alerting on error rate, investigate".